**The recorded support-desk run: date and settings**

The example run in `examples/support-desk/example-run/` of `anthropics/single-agent-loop-kit` was made on 2026-10-08 with this model setting:

```bash
KIT_MODEL=claude-opus-5
```

Each variant was run for two reps, meaning every eval task was attempted twice, and no harness errors occurred. Claude Code carried out the work from the runbook prompt. It did not see `ANSWER-KEY.md`, which gives the verdict each subagent was built to deserve, or `single_loop/`, which holds the same agent rewritten as a single loop.